An operations analyst at a regional airline notices that a booking service shows no requests at all on her dashboard. She cannot tell whether the service has failed or whether this hour is simply quiet.

Zero-traffic questions are one of the stated uses of service-health, a skill in the Rootly plugin for Claude. The skill assesses whether a service is down, healthy, or deteriorating. It works from the service's errors, latency, and traffic, together with their baselines, meaning the usual levels for those measures. The baseline is what bears on her question, since zero traffic means something different for a service that is normally busy at that hour than for one that is normally idle. The same skill is also meant for recurring spikes and for health checks and trends.